Receiving a failed-check email from Anthropic about your own bucket while the Claude Console shows no **Failed last check** label isn't a contradiction in the Enterprise Frontier Safeguards beta. Anthropic's daily check covers buckets that workspaces have stopped using, and Anthropic usually emails when one fails, but the label stays the same. For an Amazon S3 bucket, the Admin API fields `healthy` and `last_checked_at` report the latest check's outcome and time when `status.type` is `draining`. The Console status that persists through a failed check is **Draining**.